**My test runs on Claude Managed Agents are finished. Do the transcripts vanish when the agent stops, or do I clean them up? And what about files I uploaded?**

Cleanup is up to you. In Claude Managed Agents (beta), a session is a running agent instance performing a task, and it is a stateful resource: its transcript persists until you delete it. You control that data and can delete sessions through the API whenever you want. Files you uploaded are deleted separately, also through the API and also at any time. A full cleanup after your tests therefore has two parts, removing the sessions and removing the uploaded files.